**I remember PreToolUse hooks having three permission outcomes: allow, deny, ask. Is that the full list for the Python Agent SDK, and what else can I return?**

There are four. `PreToolUseHookSpecificOutput`, the type returned under `hookSpecificOutput` with `hookEventName` set to `"PreToolUse"`, accepts `"allow"`, `"deny"`, `"ask"` or `"defer"` for `permissionDecision`. Its other optional fields are `permissionDecisionReason` (a string), `updatedInput` (a `dict[str, Any]`) and `additionalContext` (a string). Only `hookEventName` is required.

This callback denies Bash commands that contain `rm -rf /`:

```python
from typing import Any
from claude_agent_sdk import HookContext


async def validate_bash_command(
    input_data: dict[str, Any], tool_use_id: str | None, context: HookContext
) -> dict[str, Any]:
    if input_data["tool_name"] == "Bash":
        command = input_data["tool_input"].get("command", "")
        if "rm -rf /" in command:
            return {
                "hookSpecificOutput": {
                    "hookEventName": "PreToolUse",
                    "permissionDecision": "deny",
                    "permissionDecisionReason": "Dangerous command blocked",
                }
            }
    return {}
```